The booking system of a climbing gym is written in Ruby, and its developer wants short welcome notes generated for new members. The gym runs on AWS, so the calls to Claude should go through Amazon Bedrock.

Anthropic's Ruby SDK covers this with `Anthropic::BedrockClient`, a client for Bedrock's `bedrock-runtime` endpoint. After `require "anthropic"`, the developer creates the client with `new` and calls `messages.create` with a model ID, a `max_tokens` limit and the messages. The reply's text is at `message.content.first.text`.

```ruby
require "anthropic"

client = Anthropic::BedrockClient.new

message = client.messages.create(
  model: "global.anthropic.claude-opus-4-6-v1",
  max_tokens: 256,
  messages: [{role: "user", content: "Write a welcome note for a new climber."}]
)

puts message.content.first.text
```

The ID names Claude Opus 4.6. On Bedrock, models numbered 4.6 or lower can return a 400 error for API version `2026-10-21`, the latest SDK's default, so the developer pins the last major version before it.